**The overloaded tool**

The tool boundary, Anthropic's commerce agents guide (September 2, 2026) warns, often becomes the place where missing backend logic is stitched together. Its example is an availability check that calls the catalog, inventory and fulfillment services, then applies substitution rules and pickup eligibility in the tool's own code. Such a tool is overloaded with domain knowledge and hard to keep correct as rules change. The fix is one backend endpoint that answers the question, called by an agent tool. Some tools genuinely fan out, as when a merchant's "get today's snapshot" query reads sales, inventory and campaign status independently.